Monday morning, several engineers at a logistics company report that links to shared Claude Code sessions, which worked fine on Friday, no longer open. Nobody changed any session's visibility. Marcus, the team lead, starts asking everyone to resend their links.

Resending misses the likely cause. When many links fail together, an organization setting is worth checking: **Share cloud sessions**. While it's off for the organization, links to shared Claude Code sessions stop opening. The same setting must be on for sharing Remote Control sessions as well as cloud sessions.

Marcus should ask an Owner of the claude.ai organization to turn it back on in **Organization settings > Data and privacy**, at claude.ai/admin-settings/data-privacy-controls. Under some compliance configurations, sessions can't be shared even with the setting on.